The customer-inquiry-intake skill in Anthropic's Claude for Manufacturing plugin tells Claude to draft the open questions for a customer as an email the estimator can actually send, not as a checklist of field names. The questions go in the order a person would ask them, with enough context that the customer can answer without opening the file again. The skill gives its reason: getting the answer back today is the metric this chain ships against.